An overnight job sends thousands of documents through the Claude API, and the results are read the next morning. Shaving seconds from each call changes nothing for any person, because no one is watching for the response. Latency tuning with `/claude-api latency-optimize` is the wrong workflow for such a job. What suits it is Batch Processing, along with the `/claude-api cost-optimize` subcommand.